`icd10_validate` and `icd10_get_details` are two tools of the ICD-10 MCP connector, which validates diagnosis codes in the Intake & Assessment subskill of Anthropic's Prior Authorization Review skill (anthropics/healthcare repository). They are called differently:

```
icd10_validate(codes=[...])
icd10_get_details(code=...)
```

The first takes all of a request's ICD-10 codes in one batch and should not be called repeatedly. The second accepts a single code only, never an array, so Claude is told to call it afterwards for each individual code.